**Q: I just created my linked billing OAuth app in the Claude Console and hoped to send the link button to our whole customer list today. Is it live as soon as it's created?**

It isn't. A new app for linked billing, the beta feature that lets customers pay Anthropic through their own Claude Console organization, starts in testing. During testing, only the test users that you list can link it, and you can list up to 10. Each of them must set a monthly limit of $50 or less.

You publish the app when you're ready for customers. Unless your organization has invoiced billing, going live also requires that you verify your app's domain and that Anthropic review the app first.